**Exit codes 2 and 6 from the MCP Inspector CLI**

*In most tools I use, exit 2 means bad arguments. Same here? And what's 6?*

Not here. The MCP Inspector CLI reports a refused command line with exit `1`. Exit `2` belongs to the `--app-info` probe and means that no MCP App was found on the tool.

Exit `6` comes from `--strict`, the flag that turns the schema portability check of `tools/list` into a gate. It means the check found a tool-schema portability problem of error severity.

```bash
mcp-inspector --cli node build/index.js --method tools/list --strict
```

Both exits are non-zero, so each also writes a single JSON error line to stderr that your script can parse.